**User profile ID support across Amazon Bedrock request types**

The user profile ID, which attributes a Claude request to an end customer, is supported on Amazon Bedrock as follows:

* **Claude in Amazon Bedrock (`bedrock-mantle`):** user profiles work.
* **Claude on Amazon Bedrock (`bedrock-runtime`):** they work with the Messages API, `InvokeModel` and `Converse`, and streaming is covered.
* **Batch inference jobs:** leave the ID out. Without it, those requests have no end-customer attribution.